Hannah's admin tool for a bicycle shop chain bookmarks her agent's saved documents by location. One of them moved from `/notes/todo.md` to another folder, and the bookmark stopped matching anything.

Memory stores on the Claude API (beta) give her a steadier handle. A memory is a text document at a path inside a store, and it has an ID such as `mem_011CZkZ9X2dpNyB6YbtxvB6e`. That ID stays the same when the memory's path changes. It is also what the API expects for work on a single document: to retrieve, update or delete a memory, you pass its ID.

Hannah calls List Memories, `GET /v1/memory_stores/{memory_store_id}/memories`, reads `id` from each `memory` item, and stores that value in her bookmarks, showing `path` only as a label. The `memory_prefix` directory markers that can appear in a listing have no ID, so she skips them.